One user may just want a video created and posted, while another exchange may go better if a sample image is shown and approved before the video gets made. A single Claude API agent can serve both cases when its tools are combinable, meaning Claude can arrange them in different ways. The example tool set that enables this is `bash` with FFMPEG, `generate_image`, `text_to_speech` and `post_media`, used by a social media video agent.